Session runtime appears nowhere in the totals, and only one run per model stands behind them. What the totals do contain is tokens, valued at list prices, with 5-minute prompt caching, and calculated one request at a time. Those are the accounting rules for the cost figures that Anthropic recorded on October 7, 2026, when Claude Haiku 4.5 and Claude Haiku 5.5 each worked through its internal Claude Managed Agents task set of 79 scripted tasks.